Most computers that can't run Claude's virtual machine gained tasks in third-party (3P) deployments with Claude Desktop v20.3155.1 on 2026-12-24. These tasks come without a shell, and scheduled tasks started running on such machines. The change affects retention: a new conversation there counts as a task, so the setting that deletes it isn't `chatSessionRetentionDays` but `taskSessionRetentionDays`, or `coworkSessionRetentionDays` under its older name.